**Matching the Metabase plugin's stated capabilities to its tool names**

The Claude Marketplace page for Metabase (claude.com/marketplace/plugins/metabase) is headed "Query and explore your Metabase data". It describes the plugin in a single sentence: "Search tables and metrics, explore field values, and construct or run queries against your data." It also names 11 tools, which are the individual operations the plugin provides. The table below sets each phrase of that sentence beside the tools whose names echo it. The grouping is made by name alone.

| Phrase in the description | Tools with matching names |
|---|---|
| Search tables and metrics | `search`, `get_table`, `get_metric` |
| Explore field values | `get_table_field_values`, `get_metric_field_values` |
| Construct or run queries | `construct_query`, `execute_query`, `query` |
| No matching phrase | `visualize_query`, `create_question`, `create_dashboard` |

Eight of the 11 tools line up with wording in the description. Tables and metrics are treated in parallel: each has a plain `get_` tool and a second tool ending in `_field_values`. For queries, the two verbs "construct" and "run" have counterparts in `construct_query` and `execute_query`, and a tool called simply `query` is listed as well.

Three tools go beyond the words of the description. The sentence says nothing of visualizing a query, creating a question or creating a dashboard, yet `visualize_query`, `create_question` and `create_dashboard` close the tool list of the Metabase plugin.